A roadmap review benefits from one page covering what customers say across local files, Slack and support tickets. In Claude Cowork, a single request can produce it. The request names three inputs: the working folder, the #product-feedback Slack channel, and open Zendesk tickets tagged feedback. It asks for "5 to 7 themes," each with a frequency count, a severity, and the best verbatim quote, and has Claude flag "which map to a Linear roadmap item versus net-new." The deliverable is a one-page Voice of Customer brief, and this request is Claude Academy's example prompt for feedback synthesis.